The owner of a fishing charter wants one Ruby script that answers a mixed question: today's weather at the harbour, plus the total anglers across two boats. Her first draft resends Claude's function requests by hand.

The Ruby SDK's tool runner, in beta, runs each requested tool and returns the result to Claude itself. After `require "anthropic"` and `Anthropic::Client.new`, pass instances of the tool classes (here `GetWeather` and `CalculateSum`, subclasses of `Anthropic::BaseTool` defined earlier in the file) to `client.beta.messages.tool_runner`. Then walk the messages with `each_message` and print only the text blocks.

```ruby
require "anthropic"

client = Anthropic::Client.new

runner = client.beta.messages.tool_runner(
  model: Anthropic::Model::CLAUDE_OPUS_5_6,
  max_tokens: 1024,
  tools: [GetWeather.new, CalculateSum.new],
  messages: [
    {role: "user", content: "Weather in Key West, FL? And 6 + 9 anglers?"}
  ]
)

runner.each_message do |message|
  message.content.each do |block|
    puts block.text if block.is_a?(Anthropic::Beta::BetaTextBlock)
  end
end
```